**The wizard says it's listening for a token exchange and nothing is happening. Isn't the Claude Console supposed to run that test for me?**

It only listens, and your workload has to make the exchange. Once the **Connect workload** wizard has created the issuer, service account and federation rule for Workload Identity Federation, it waits 15 minutes for a successful token exchange, in which the workload swaps its identity provider's JWT for an Anthropic access token. Run the workload so that it authenticates to the Claude API within that window, and the test confirms the setup works.

Missing the window doesn't cost you the setup. All three resources persist, and you can rerun the test from the federation rule's detail page.